Scaling operations before attackers can exploit security gaps is one purpose stated in a Claude Marketplace listing for an exposure management product. The same listing pairs that purpose with two others, removing what it calls "manual drudgery" and coordinating complex workflows "at machine speed". All three are presented there as reasons to use Tenable Hexa AI.